**Q: Writing a switch on why the agent loop stopped, TypeScript Agent SDK. Which field, which values?**

Use `terminal_reason` on `SDKResultMessage`. It is an optional field on both success and error results, and it states why the loop ended. There are nineteen possible values:

- `"completed"`
- `"max_turns"`
- `"tool_deferred"`
- `"aborted_streaming"`
- `"aborted_tools"`
- `"hook_stopped"`
- `"stop_hook_prevented"`
- `"background_requested"`
- `"blocking_limit"`
- `"rapid_refill_breaker"`
- `"prompt_too_long"`
- `"image_error"`
- `"model_error"`
- `"api_error"`
- `"malformed_tool_use_exhausted"`
- `"budget_exhausted"`
- `"structured_output_retry_exhausted"`
- `"tool_deferred_unavailable"`
- `"turn_setup_failed"`

Because the field is optional in the type, your switch also needs a branch for `undefined`.